Going back to the certificate authority (CA) that you used before doesn't settle what each proxy of a Claude Enterprise MCP tunnel serves. One of them, perhaps on an added host, might still present a certificate issued by the replacement. When that is possible, the engineer preparing the list of expected CAs for the tunnel check also adds the new CA's fingerprint.